To keep a tidy history, a moving company's quote bot re-adds whatever Claude last said to the message list, good reply or bad. One of its tools holds a truck for a given date, and the developer assumes a broken reply can't trigger it.

With the Claude SDK tool runner (beta) in TypeScript or PHP, that habit can trigger it. On models later than Claude 5.5, the stop reason `schema_enforcement_failed` can mark a turn whose output didn't match its schema. The runner normally doesn't execute that turn's tool calls. It does execute them if your code makes the failed turn the last message through `pushMessages()` or `setMessagesParams()`, the two methods that change the runner's state from inside the loop.

So the bot should read the stop reason before it re-adds anything and leave a failed turn out. A retry belongs in a new runner whose messages omit that turn.